Lena is a solo founder building a meal-subscription service. A friend suggested she try Temporal's cloud offering, but she has never used it. She would like someone to get it ready for her and show one example actually running there.

That request matches `temporal-cloud-setup`, one of four skills in the Temporal plugin for Claude. According to the plugin's marketplace listing, the skill sets up Temporal Cloud and runs a sample Workflow on it for the user, "doing the work end to end." The listing says to use it when the user wants to set up Temporal Cloud or get started on Temporal Cloud, which describes Lena's position as a newcomer.

She goes to claude.com/marketplace/plugins/temporal, selects "Add to Claude", and then tells Claude that she wants to get started on Temporal Cloud.